**What a `--permission-prompt-tool` tool must return in Claude Code**

The tool passed to `--permission-prompt-tool` answers whether a waiting tool call may run. It must return one text block whose text is one of these:

```json
{"behavior": "allow"}
```

```json
{"behavior": "deny", "message": "<reason>"}
```

To change the call's input, add `updatedInput` to the `allow` object. From v2.1.86 through v2.1.206, an `allow` needed `"updatedInput": {}` to keep the input. An answer Claude Code can't read leaves the waiting call unrun.